# Prompt Review: Two Drafts Intended for Claude

A reviewer checks two draft prompts against the "clear" and "direct" principles taught in the Claude Academy course on Claude with Google Cloud's Vertex AI.

## Draft 1

```
I need to know about those things people put on their roofs that use sun - those solar panel things, I think they're called
```

**Reviewer comment: not clear.** A clear prompt uses simple language that anyone can follow, states exactly what the writer wants without circling the topic, and puts a straightforward statement of Claude's task first. This draft is vague. It wanders toward its subject and never says what Claude should produce.

**Suggested change:**

```
Write three paragraphs about how solar panels work.
```

The replacement names the subject plainly and specifies the output: three paragraphs on how the panels work.

## Draft 2

```
I was reading about renewable energy and geothermal energy sounds neat. What countries use it?
```

**Reviewer comment: not direct.** Directness is about the structure of the request. It asks for instructions in place of questions, and for a direct action verb at the start, with "Write," "Create," and "Generate" as typical choices. This draft opens with the writer's reading habits and closes with a question.

**Suggested change:**

```
Identify three countries that use geothermal energy. Include generation stats for each.
```

Both sentences of the revision are instructions, and each begins with an action verb: "Identify" and "Include." The revision also fixes the number of countries at three and asks for generation stats on every one of them.